An error-free plan doesn't prove that a replacement will go through with the Anthropic Terraform provider. When `-replace`, `replace_triggered_by`, or tainting forces it, Terraform gives the provider no notice, and a protected resource makes the apply fail. By that point, dependents of the resource may already be destroyed. Replacements that stem from editing the configuration are caught sooner, during planning. Both failures come from `deletion_protection` being on, so disable it beforehand.